Look through the definition of the "Code Reviewer" agent in Claude Managed Agents (beta `managed-agents-2026-04-01`) and you will find no repository in it. The body sent to `POST /v1/agents` has four keys: `name`, `model`, `system` and `tools`. The repo URL, the `ghp_...` value for `authorization_token` and the `feature-branch` checkout arrive in the second request, which starts a session for the agent that now exists. That request is `POST /v1/sessions`, and the three details sit in a `github_repository` object inside its `resources` array.